The Claude 3 model family (Haiku, Sonnet and Opus) was integral to two features of Cody, Sourcegraph's AI coding assistant, according to Anthropic's Sourcegraph case study. One was chat, where developers ask questions and receive answers related to their entire codebase. The other was custom commands, with which developers request that Cody perform specific tasks, such as refactoring code or generating documentation.